When Claude Code restarts to switch renderers, it can hand rules to the new process through `--allowed-tools` and `--disallowed-tools`, but ask rules have no flag of their own. If a hook or SDK caller's permission update placed ask rules next to the ones those two flags carry, `/tui` declines the switch. The `Cannot switch renderers in this session` message then names the cause as `ask-before-running rules with no command-line form`.